A woman who sells handmade candles online types a one-line request into her Claude session: she wants a "promo video" for her new scent. She hasn't said whether anyone should talk in it.

The `quickdesign` skill, published in the anthropics/claude-plugins-community repository, teaches Claude to generate media through the QuickDesign CLI, and it tells Claude not to guess here. Wording like "UGC video", "promo video" or "ad video" can mean a spoken creator clip or a motion-only piece with text added later, and both are legitimate formats. Claude calls `AskUserQuestion`, a tool that shows a structured list of options, with two choices: spoken, accompanied by a draft hook of 4-8 words, or silent with overlay text added in post. It recommends whichever fits her brief better. Picking one silently as a default is what the skill forbids.